**Why would the higher-limits form return an error on send?**

*I'm writing an internal runbook for Claude Models on Google Cloud (Anthropic managed). When is the Console form off the table, and what's the fallback?*

Three configurations rule out the form: HIPAA readiness enabled, a zero data retention (ZDR) arrangement, or customer-managed encryption keys (CMEK) turned on. Any one is enough. Such an organization sees either **Contact sales** on the Claude Console's Rate limits page or an error when it submits the request. The fallback is its Anthropic account representative, or sales at https://claude.com/contact-sales.

That route isn't reserved for those cases. An organization with none of the three settings can use the form, and it can also contact its representative or sales.